# Troubleshooting: a Claude connector's page has no connect button

**Applies to:** Claude Team and Enterprise plans, on claude.ai and in the Claude desktop app.

**Symptom:** You open a listing in the Connectors directory to add a connector, which is a link that lets Claude work with an outside service such as your documents. Where you expected **Connect to Claude** or **Add**, the page shows **Request**, or a note telling you to ask an organization Owner.

**Cause:** The connector has not been added for your organization. On these plans the order is fixed: an Owner adds the connector for the organization first, and members connect with their own account afterward.

**If you are a member:** An Owner has to act before you can continue. Once the connector has been added for the organization, return to its page and connect your own account.

**If you are an Owner:** Look on the connector's page for **Connect for your team** or **Make available to org members**, and select it. When the page has an **Admin** menu, the option is inside that menu. Selecting it adds the connector for everyone in your organization. Your own account is a second step: select **Connect to Claude** or **Add**, whichever the page shows.

**A different case that looks similar:** In the list of your connectors at https://claude.ai/customize/connectors/yours, a missing **Connect** button is not a fault. After sign-in finishes and you are back in Claude, a connector that connected successfully appears in that list without the button.